`vault_ids` attaches to a Claude Managed Agents (beta) session only when that session is created, so it cannot be added mid-run. The `tools` and `mcp_servers` settings are more flexible: `sessions.update()` changes them on one running session. That call leaves the agent object, the persisted config that the session references, untouched.